What would a colleague need in order to do this job? That question decides which lines stay in a set of written instructions for Claude and which get cut. Since each line is the kind of text the user could have typed personally, the user is able to read through it, challenge what seems unnecessary and shorten it. Instructions of this kind, which Claude opens when the job calls for them, make up a skill.